**In my srt integration I treat an empty `denyOnly` as "nothing is read-denied". Still safe?**

No. In Anthropic Sandbox Runtime (srt), an empty `denyOnly` no longer means that nothing is read-denied, and no compile error flags this. Entries marked with `"literal": true`, which name a path and are never patterns, travel in separate fields. `getFsReadConfig()` and `getFsWriteConfig()` carry them in `literalDenyOnly`, `literalAllowWithinDeny`, `literalAllowOnly` and `literalDenyWithinAllow`, each of which may be absent when it has no entries.

Hand those objects on whole instead of rebuilding them from `denyOnly` and `allowOnly`. To get every path the command may write, use:

```ts
writeRootsOf(getFsWriteConfig())
```